**The Gmail fallback in the contract-review skill**

The contract-review skill of Anthropic's Small Business plugin includes a fallback for two situations: Gmail is not connected, or no matching attachment is found. In either case the skill gives Claude this message for the user:

```
"I didn't find a recent contract attachment in Gmail — can you forward it or attach the file directly?"
```

The wording reports that no recent contract attachment turned up and offers two ways to supply the document.